**Q: There's a `wrkspc_` value showing up in my Claude API response headers. I never created a workspace. What is it?**

You're looking at the `anthropic-workspace-id` response header, which was added to the Claude API on August 11, 2026. It carries the ID of the workspace that the request's API key or access token resolved to, and those IDs start with `wrkspc_`.

The header also covers your organization's default workspace, which is why it can appear when you haven't set up a workspace of your own. It becomes handy once several credentials are in play: read the header on a response and you know which workspace stood behind that request, whether it was authenticated with an API key or an access token.